Yesterday a Microsoft 365 administrator at a property manager uploaded corrected settings for the Claude for Office add-in, yet staff still see the old ones. The `debug` command of Anthropic's claude-for-msft-365-install plugin explains that two caches, each on its own clock, can hold a stale manifest.

The service layer runs from M365 Admin Center through Exchange Online to the client. Updates take up to 72 hours there, and fresh deploys take 24 hours. It is cleared by waiting or by redeploying with a fresh `<Id>` in the manifest.

The client layer is the Office app's Wef folder on each machine. It lasts until the app restarts, sometimes longer, and is cleared by removing the cached manifests.

One day after an update, the administrator is still inside the 72-hour service window, so old config can persist even on a machine whose client cache is clean.